**Reading an incoming cease-and-desist letter: the first three steps**

Receive mode of the cease-desist skill, part of the ip-legal plugin in Anthropic's claude-for-legal GitHub repository, triages a cease-and-desist letter that someone else has sent. It is invoked with `/ip-legal:cease-desist --receive`, and its opening steps move from the letter to the sender's claim and then to the recipient's own position.

Step 1 is extraction. Claude is told to pull out the sender, the recipient, the delivery method and date, the asserted right, the alleged conduct, the legal basis, the demand with any stated deadline, the threats, and the tone, graded firm, soft or scorched-earth. A counsel signature, the skill observes, usually signals seriousness.

Step 2 is a structured read of the assertion and expressly not a legal opinion. It covers rights validity, the plausibility of confusion, similarity or infringement, overbreadth, timing, and forum, meaning where the sender would sue and whether the recipient has a declaratory judgment opportunity. Registrations are checked in USPTO TSDR, EUIPO eSearch and Copyright Office records, with a flag on any that look dormant or not in force. Common-law claims are weighed on the evidence the sender actually cites. For trademarks, likelihood of confusion turns on multi-factor tests (Polaroid, AMF, Sleekcraft) that depend on the circuit, so the forum's test is marked `[SME VERIFY]` for expert checking. Copyright turns on access plus substantial similarity. Date problems visible in the letter are flagged, including laches, statute of limitations, and registration timing for US copyright statutory damages.

Step 3 looks inward. It asks whether the record shows actual infringement, how the cost of compliance compares with the cost of a fight, whether the sender is a troll or a real claimant (public dockets are checked if time permits), and what else is at stake: brand equity, customer relationships and precedent for similar inbound letters.